**Q: Which Claude models will cache a prompt of roughly 600 tokens?**

A: The ones whose minimum cacheable prompt length is 512 tokens. For Claude prompt caching, that group is:

- Claude Fable 5.2, Fable 5.1 and Fable 5
- Claude Mythos 5.2, Mythos 5.1 and Mythos 5
- Claude Opus 5.6, Opus 5.5 and Opus 5
- Claude Sonnet 5.6 and Sonnet 5.5
- Claude Haiku 5.5

Note that Claude Sonnet 5 is not in this group; it needs 1,024 tokens. The 512-token minimum holds wherever these models are available on the Claude API, Claude Platform on AWS, Claude Models on Google Cloud (Google managed) and Claude in Microsoft Foundry.